**The MagicSchool Connector: an overview**

The MagicSchool Connector appears on the Claude marketplace under the name MagicSchool AI. It gives educators a way to take teaching content from Claude and save it directly into their MagicSchool Resource Library, the place in MagicSchool where imported materials are stored. Availability is not up to the individual teacher. The educator's organization controls whether the connector is offered, and it works only when the organization has enabled it.

The materials that it handles are classroom-ready ones. Lesson plans, activities, planning notes and reusable instructional resources can all be imported. After an import, the educator can open the item in MagicSchool at a later time and edit it there.

Content moves in one direction. The connector is designed to be import-only, which means that it saves new content the user chooses to send into MagicSchool and brings nothing back out. It cannot read, search, retrieve or export any of the following:

- existing MagicSchool documents
- Resource Library items
- chat history
- student data
- classroom data
- connected school systems
- district knowledge

Once an item has arrived, it is treated like any manually saved item. According to the listing, imported content is stored in the Resource Library under MagicSchool's normal retention and privacy policies, the same as if the educator had saved it by hand in MagicSchool.